Memory is the only place a self-hosted Claude Managed Agents server has for its data when no database is in use, and a restart wipes that memory clean. To keep agents, sessions, and session history across restarts, give the server a database. The database that self-hosted Managed Agents uses is PostgreSQL, at version 16 or any later version.